**So nav-tieout reports the problems but leaves the LP statement untouched, right? What do I actually get back?**

That's right. The nav-tieout skill, part of the statement-auditor plugin in Anthropic's financial-services repository, says: "Do not edit the statement — the publisher acts on the flags after review." Claude's role under the skill is to test the limited partner's (LP's) statement against the fund's NAV (net asset value) pack and report the results. The output has three parts: a pass or fail result for each line, the recomputed values placed alongside the statement's values, and a list of flags. Acting on those flags falls to the publisher, after review.